**Manual and Plan permission modes in Claude Code**

Manual and Plan are two of the permission modes in Claude Code, the choices that set what Claude can do without asking you. In Manual mode, Claude asks before file edits and before shell commands. In Plan mode, Claude explores and proposes a plan before starting the work. The other modes offered alongside them include Auto and Accept edits.